**New to Inference hooks: what's the difference between "Check prompts and tool calls" and "Validate tool calls"? The second one is locked for me.**

Both switches choose what Inference hooks (Claude Enterprise) send to your AI security server, and both are on by default. **Check prompts and tool calls** sends each prompt. **Validate tool calls** adds the tool calls in each of Claude's responses, and holds them until your server's verdict arrives, so they are judged before they run.

The second depends on the first. While **Check prompts and tool calls** is off, **Validate tool calls** appears as off and can't be changed, so check that first switch. Neither sends anything unless **Enforce verdicts** is on.